**Script-computed text is not a user request**

A subagent inside a Claude Code dynamic workflow receives its instructions from the JavaScript script that orchestrates the run. Claude Code labels those instructions as text the script computed. As a result, the classifier that reviews the subagent's actions does not treat them as something the user asked for. This rule applies in auto mode, the classifier-reviewed permission mode, and the text it covers is the prompt argument of the script's `agent()` call.